Neither a diagnosis code nor a clinical status has to be present when a diagnosis-type record is written in FHIR R4, going by the `fhir-developer` skill in Anthropic's Claude for Healthcare plugin. The skill's resource examples reference treats `code` and `clinicalStatus` as optional and asks for just one element, `subject`, which its example writes as `{"reference": "Patient/123"}`. The resource these rules describe is Condition.